**AI Agents and the Three Startup Constraints**

Anthropic's article "Building AI agents for startups," published November 3, 2025 under the Claude Platform product, starts from a distinction between two kinds of AI. Traditional AI tools need a person directing them constantly before information becomes action. AI agents, the article argues, can manage business processes autonomously with human-in-the-loop oversight, meaning that people still supervise the work.

The article ties the value of agents to three resource constraints that it says every startup faces, and it illustrates each one with company results.

*Time lost to repetitive work.* Agents reclaim hours spent on operational busywork. ClassDojo, described as an education platform serving 45 million users across 90% of US elementary schools, uses Claude to power Sidekick, its AI teaching assistant. Administrative work that once took a teacher 20-30 minutes per class roster was reduced to seconds, according to the article.

*Expertise missing in-house.* Agents supply specialized skills that the team lacks. Gradient Labs, an AI-powered customer support platform for financial institutions, was reported as maintaining 80-90% resolution rates in complex financial support, with 98% customer satisfaction.

*Quality at startup speed.* Agents keep standards high while the company moves quickly. StackBlitz integrated Claude into its product Bolt and went from zero to $4M in annual recurring revenue (ARR) in 4 weeks. The article adds that users saw a 99% reduction in application development costs while maintaining production-ready quality.

All of these figures are as Anthropic reported them in November 2025.